For several Claude Agent SDK conversations to appear together in one session list, their transcripts have to be stored in the same place. Storage follows the path `~/.claude/projects/<encoded-cwd>/<session-id>.jsonl`, where the folder name comes from the project directory. In Python, that directory is set with `cwd` on `ClaudeAgentOptions`, and the same path is later handed to `list_sessions()` (SDK v0.1.51 or newer):

```python
from pathlib import Path
from claude_agent_sdk import ClaudeAgentOptions, list_sessions

project = str(Path("session_browser_demo").resolve())
opts = ClaudeAgentOptions(cwd=project)
# ...run query() with options=opts, then:
sessions = list_sessions(directory=project)
```